**No API key** is an entry on the Cost and Usage pages of the Claude Console. It includes Claude Code usage from developers who signed in without an API key. It is a different label from **No user**, which appears when those pages are grouped by user and marks usage not tied to a person.